**Q: Could someone show Python for a one-off Claude Managed Agents session that uses a different model and no system prompt? I want to leave the saved agent alone.**

Use a per-session override when you create the session with the Python SDK:

```python
session = client.beta.sessions.create(
    agent={
        "type": "agent_with_overrides",
        "id": agent.id,
        "model": "claude-opus-5-6",
        "system": None,
    },
    environment_id=environment_id,
)
```

The `model` value swaps the agent's model for `claude-opus-5-6` in this session. Setting `system` to `None` sends `null`, which clears the system prompt. Dropping the key would inherit the agent's prompt instead. Because the object has no `version`, the base is the agent's latest version. The `tools`, `mcp_servers` and `skills` fields aren't mentioned, so they come from that version unchanged.